**Deciding early how to judge a Claude rollout**

How will a nonprofit know whether its Claude rollout is working? Admins settle that at the start by using surveys and their usage analytics dashboard to define success metrics, and by attaching success criteria to their change management strategy. In the Claude for nonprofits framework, both tasks are recommended actions of Phase 1, Foundation, which comes before the first users are activated.